Metering for the Claude API tool search tool, which finds and loads tool definitions on demand, does not treat it as a separate server tool. No tool search field exists in the response's `usage.server_tool_use` object. Its effect on usage shows up as input tokens instead: every definition that a search loads into context is counted the same way as any other tool definition.